**Are there prebuilt images for self-hosted Claude Managed Agents sandboxes? ARM nodes here.**

Yes, and ARM is covered. Every `sandboxes-vX.Y.Z` release publishes two multi-platform images for `linux/amd64` and `linux/arm64`, tagged with the release's version:

```
us-docker.pkg.dev/anthropic-public-registry/sandboxes/cma-dispatcher
us-docker.pkg.dev/anthropic-public-registry/sandboxes/cma-sandbox
```

The first, `cma-dispatcher`, contains the dispatcher binary on a distroless base with a CA bundle and nothing else. The second, `cma-sandbox`, is what each session's pod runs. It is Alpine with `bash`, `curl`, `jq`, the `fetch.sh` and `worker.sh` scripts, and the `ant` binary. The `ant` binary is the one that `image/Dockerfile` pins, and the release notes name it.